Before writing a single feature, a developer porting a wine cellar inventory app to iOS starts a spreadsheet tracking which Claude model tolerates which request setting, because one wrong field makes a call fail outright.

Claude for Foundation Models, the beta Swift package that plugs Claude into Apple's Foundation Models framework on the OS 27 betas, already keeps that record. Every `ClaudeModel` value states what its model accepts in five areas: sampling parameters, effort levels, adaptive thinking, structured output and image input. The package consults these capabilities when deciding which request fields to send. It does so because a field that the model rejects is a hard error.

With a compiled-in constant, the capabilities come along automatically:

```swift
ClaudeLanguageModel(name: .opus5_5, auth: auth)
```

Here `.opus5_5` is the constant for `claude-opus-5-5`, and `auth` is the app's credential.